A freelance designer manages brochures for two clients, each with a separate Flipsnack account. She wants to know which client's flipbooks Claude will reach once she links it up, and how the link is made.

The Flipsnack connector for Claude uses Flipsnack's own API, the programmatic interface through which other software calls the service. To connect, she signs in with a Flipsnack account through OAuth, the sign-in method the connector uses for authorization. Every call is then limited to the account she signed in with.

So the sign-in decides the scope. If she signs in with the first client's account, the lists, updates and analytics all concern that account, and the second client's collections are out of reach of those calls. The connector also requires admin access to a Flipsnack workspace on a paid plan.